While implementing background jobs on a Model Context Protocol (MCP) server for a logistics firm, a developer answers lookups for unknown job IDs with an empty result, and clients keep polling forever. SEP-1686 (Tasks, created 2025-10-20) prescribes a real error. The receiver, meaning the side that runs the task, MUST return JSON-RPC code `-32602` (Invalid params) when the `taskId` in `tasks/get`, `tasks/list` or `tasks/result` is invalid or nonexistent:

```json
{
  "jsonrpc": "2.0",
  "id": 70,
  "error": {
    "code": -32602,
    "message": "Failed to retrieve task: Task not found"
  }
}
```

The same code is required when `tasks/list` gets a pagination cursor that is invalid or does not exist. These rules describe the experimental tasks feature in the `2025-11-25` specification, and the current specification is authoritative for present requirements.